Back from lunch, a data engineer named Tobias sees a quiet terminal. Before leaving, he had Claude following up on a pipeline pull request, and he can't tell whether Claude is still on the job or quit an hour ago.

In Claude Code, that ongoing work is called a watch, and it starts after `/ship`'s review or when `/steward` is typed. To check whether one is still running, Tobias types this in his terminal session while Claude is idle:

```
/tasks
```

If the watch has ended, he looks for a line that starts `Stopped watching`. The reason follows the word "because", for example `the watch was cancelled` or `the watch reached its time limit`. The line may also give a command, and if it does, typing that command is how he starts the watch again.